Generating full-stack web apps from a user's prompt, automating cloud deployment processes, and producing better code with fewer errors were the capabilities that Lazy AI gained from an AI model integration. Anthropic's customer story on Lazy AI, a platform for building web applications through conversational prompts, identifies the model it adopted for these coding tasks as Claude 3.5 Sonnet.